Settings for Claude in Slack can be aimed at a single channel, whether public or private. They can instead cover one Slack workspace, or the entire organization through the **Slack** page, which acts as the root and stands for all of Slack. Those are the only three levels, and Claude Tag uses the word scope for each of them.